**Q: After `qc_analysis.py` finishes, do I still get an unfiltered copy of my data, and where does everything land?**

You do. The `qc_analysis.py` script from the single-cell-rna-qc skill in Anthropic's Bio-Research plugin writes `<input_basename>_with_qc.h5ad`, the original data with quality control (QC) annotations preserved, alongside `<input_basename>_filtered.h5ad`, the filtered dataset ready for downstream analysis. Three plots come with them: `qc_metrics_before_filtering.png`, `qc_filtering_thresholds.png` (MAD-based threshold overlays) and `qc_metrics_after_filtering.png`. All five files go to `<input_basename>_qc_results/` by default, where `<input_basename>` is taken from your input file, or to the directory given by `--output-dir`.